**Q: Is the formula-injection escaping in the tabular-review skill something I can skip? And does CSV need anything extra?**

It can't be skipped. The tabular-review skill, in the corporate-legal plugin of Anthropic's claude-for-legal repository, says of the defense, "This is not optional." Formula injection happens when cell text is interpreted as a formula. The skill's reasoning is that a spreadsheet which triggers a macro or exfiltrates data via DDE (Dynamic Data Exchange) when the user opens it in Excel is a supply-chain attack on that user.

CSV output does need more. Besides the single-quote prefix that keeps text from executing, it must escape embedded commas, double quotes and newlines using RFC 4180 quoting.